With `AWS_REGION` and `ANTHROPIC_AWS_WORKSPACE_ID` set in the environment, a Python script can call Claude Platform on AWS without passing a region or workspace in code. Customers who hold a Zero Data Retention (ZDR) arrangement have one check to make first: whether it covers Claude Opus 5.6, the model requested below. The class that reads both variables is the beta client `AnthropicAWS`.

```python
from anthropic import AnthropicAWS

client = AnthropicAWS()

reply = client.messages.create(
    model="claude-opus-5-6",
    max_tokens=1024,
    messages=[{"role": "user", "content": "Hello!"}],
)
print(reply)
```